**What the customer-inquiry-intake skill does when an input is missing**

The customer-inquiry-intake skill in the Claude for Manufacturing plugin reads a customer's request for quotation (RFQ) and returns a provisional bid/no-bid recommendation. It needs no connector at all: a pasted email and an uploaded PDF are enough to run it. Four missing inputs each have a stated consequence.

| Unavailable input | Behaviour the skill prescribes |
|---|---|
| Microsoft 365 | The RFQ is accepted pasted or uploaded, and extraction is unchanged. |
| Capability profile | The recommendation is constraint-free and says so, since manufacturability could not be checked against a profile that was absent. |
| ERP closed-work-order cost | Scoring rests on capability and dates alone and says so, as no actual-cost comparable is available. |
| Prior quote history | The skill states that there is no precedent to compare against, and does not read the absence as a new part. |

Losing Microsoft 365 changes only how the RFQ arrives. The other three gaps reduce what could be checked, so each must be declared. The reason given is that a recommendation which does not name what it could not check reads exactly like one that checked everything. The plugin's shared file `absent-is-not-zero.md` exists to prevent that failure.

A blank inside the RFQ itself is handled in a related way. The skill checks manufacturability first, and a hard disqualifier stops the sequence before the customer is asked anything. A disqualifier that can only be argued from a missing field does not count as one, however. The skill treats it as a scoring input and tells Claude never to stop the sequence on a blank.